**Our enormous research batch on the Claude API leans on web search for each item and is running slower than our usual jobs. Should I add my own backoff logic?**

You don't need to. The Message Batches worker throttles the `web_search` server tool for each organization, so that highly concurrent batch processing doesn't exhaust your organization's web-search rate limit. When a request is throttled, the batch retries it automatically, with no handling required in your code.

The trade-off is time: very large web-search batches might take longer to complete, which may explain the slowdown you're seeing. Keep checking the batch's `processing_status` until it reaches `ended`, and allow extra time in your schedule for big search-heavy batches.